**Why a user can drop the organization's Claude Desktop settings**

Signing out, deleting the app's data, and setting up a personal inference provider in the app are three examples of how a Claude Desktop user can stop running on their organization's settings. These exits exist because the sign-in is stored in the user's own application data directory and the app is what applies the settings on the device. An organization that relies only on the Enterprise Admin Console therefore has no guarantee that a device stays on its configuration.